**Q: What does a stateless MCP server send when a retried `tools/call` carries answers, but not the one it asked for?**

It asks again. In the ephemeral (no server-side state) workflow of Model Context Protocol SEP-2322 (Multi Round-Trip Requests, Final, created 2026-02-03), suppose the client retries `get_weather` with `inputResponses` containing only an unrequested key, `not_requested_info`. The server's `result` then looks like this:

```json
{
  "resultType": "input_required",
  "inputRequests": {
    "github_login": {
      "method": "elicitation/create",
      "params": {
        "mode": "form",
        "message": "Please provide your GitHub username",
        "requestedSchema": {
          "type": "object",
          "properties": { "name": { "type": "string" } },
          "required": ["name"]
        }
      }
    }
  }
}
```

The client must answer that elicitation for the tool call to complete. The SEP shows the design as accepted, so consult the current MCP specification for later revisions.